When quoted language needs to be verified against known cases, Claude can turn to a connector from the Claude marketplace that is built for U.S. primary law. The Descrybe Legal Engine listing names this check as one of the things its Descrybe Connector can do, and the last entry in the connector's list of tools is `verify_quote`.